Rather than explaining a feature request through slides or a written document, one non-developer at Epic used AI to build a full, interactive prototype and shared it as a quick link that others explored and refined together. The requested functionality was for MyChart, and the builder was a pharmacist employed at Epic. Seth Hain, Epic's SVP of R&D, offered the story in Anthropic's customer Q&A to illustrate how non-developers apply tools like Claude Code to their own work.